A procurement analyst at a manufacturer has one total for what the company spends on Claude, and a director who wants it split two ways: by seat, and by where the work happens. Dividing the total evenly across headcount has not satisfied anyone.

The breakdown is in the CSV exports from the usage analytics dashboard in the Claude admin console. These exports cover Team and Enterprise plan usage and include per-seat and per-surface spend, which gives the analyst both views for Claude for M365 (Claude for Excel, PowerPoint, Word, and Outlook). An administrator generates and downloads the file by following the support article "View usage analytics for Team and Enterprise plans."

The exports apply when users sign in with their Claude accounts directly. Where requests go through Amazon Bedrock, Google Cloud Vertex AI, Microsoft Foundry, or an LLM gateway, spend is tracked through cloud billing and gateway logging.